**Cogent ranks vulnerabilities by their standard severity label like other tools, right?**

No. The Cogent case study on claude.com sets Cogent's approach against exactly that practice. Traditional risk scoring assigns severity from the vulnerability itself and not from the environment it sits in, even though a large enterprise typically faces millions of vulnerability-asset combinations at any given time. Cogent's Claude-based agents weigh four things instead: real-world exploitability, how critical the affected asset is to the business, whether that asset is exposed to the internet, and which compensating controls are already in place. What comes out is a ranked list reflecting actual business risk, and the case study says false positives drop as a result.